**`BetaIncompleteContentBlock`**

`BetaIncompleteContentBlock` is a union type in the Claude beta Messages API, meaning that a value of this type is one of several block types. It has five members, which cover text, thinking, tool use, server tool use and MCP tool use. Their names are `BetaIncompleteTextBlock`, `BetaIncompleteThinkingBlock`, `BetaIncompleteToolUseBlock`, `BetaIncompleteServerToolUseBlock` and `BetaIncompleteMCPToolUseBlock`.

```
BetaIncompleteContentBlock =
    BetaIncompleteTextBlock
    or BetaIncompleteThinkingBlock
    or BetaIncompleteToolUseBlock
    or BetaIncompleteServerToolUseBlock
    or BetaIncompleteMCPToolUseBlock
```